**Will disabling Inference hooks wipe our setup? I don't want to re-enter headers and hand out a new secret.**

The connection setup survives. Inference hooks in Claude Enterprise has two levels of off: **Enforce verdicts** on the Inference hooks settings page, and **Allow for your organization** in **Data and privacy** settings. With either one, the endpoint configuration for your AI security server, your custom headers, and your signing secret are all kept.

Access is where they differ. With **Enforce verdicts** off you can still open the settings page, whereas **Allow for your organization** off makes the settings unavailable until you re-enable it, at which point **Enforce verdicts** is forced off and needs turning on again.